**Timeline: two late-2026 sessions in the Claude Startup Webinars series**

Anthropic's page for Claude Startup Webinars listed two sessions, one in November 2026 and one in December 2026. That spacing matches the stated rhythm of the series, which consists of live monthly sessions for Claude Startups members. In each month's session, the Anthropic team and partners dig deeply into a single topic that startups are dealing with, and the subjects extend from evals to keeping costs in check.

**November 9, 2026.** The first listed webinar was "Evals for AI Agents: How to Get the Most Out of Every New Model." The word "evals" is shorthand for evaluations, meaning tests of how well an AI system does its job. Evals are also one of the two example topics that Anthropic names when it describes the series.

**December 10, 2026.** The second listed webinar carried the title "Building an AGI-Pilled Company." AGI is the common abbreviation for artificial general intelligence. This date comes 31 days after the November session.

| Date listed | Webinar title |
|---|---|
| Nov 9, 2026 | Evals for AI Agents: How to Get the Most Out of Every New Model |
| Dec 10, 2026 | Building an AGI-Pilled Company |

Going by their titles, the November session concerns testing AI agents as new models arrive, while the December session concerns building a company.